**Automatic exclusions in ap-processor**

The ap-processor skill in Anthropic's Small Business plugin automatically leaves four kinds of bills out of a proposed payment run:

- Bills with unresolved exceptions
- Bills with a low-confidence total
- Anything already paid by card through Ramp or Expensify
- Bills in active dispute

Exclusion is not meant to be quiet. The skill instructs Claude to tell the owner what was excluded and why, and its Payment Run reference gives the reason: "A silently dropped bill becomes a late bill."